`user.define_outcome` is the event that gives a Claude Managed Agents (beta) session a goal and a rubric to be graded against, and a session handles only one such outcome at a time. Chaining is done in sequence. The next `user.define_outcome` is sent only after the earlier outcome has emitted a terminal `span.outcome_evaluation_end`, the grader's result event, with a result of `satisfied`, `max_iterations_reached`, `failed` or `interrupted`.